The overall stopping rule of an eval-driven Claude cost-reduction search has two branches, both decided by the joint confirm run. If the confirm passes its gates, the configuration ships. If it fails, the team reports the best gated configuration honestly. Re-searching on the confirm data is ruled out, so a failed confirm does not start another round of tuning on those results.